Archiving the wrong person's agent schedules is a real risk when cleaning up after a departure on self-hosted Claude Managed Agents. If the list request lacks either the `managed-agents-2026-04-01` or the `self-hosted-2026-12-01` beta, the server returns all users' scheduled deployments, so inspect the creator on every result first. To narrow the list to one creator, get the person's subject from your identity provider (the `sub` claim, or the claim named by `subject_claim` if you set it), percent-encode it, and pass it as `created_by_ids[]`.